**How does the Message Batches API show up in Claude's organization rate limits? Need the JSON shape for a test fixture.**

It gets its own entry, with group type `batch`. This is the batch entry from an example response of the Rate Limits API endpoint `/v1/organizations/rate_limits`:

```json
{
  "id": "rlt_01EyY8kq14eviKJPgepbgBH4",
  "type": "rate_limit",
  "group": { "type": "batch", "id": "rlg_01Wn3pBz6kCg9vHtQ7mLxD5a" },
  "models": null,
  "limits": [{ "type": "enqueued_batch_requests", "value": 500000 }]
}
```

Three things differ from a model entry. The `group` object has no `display_name`, which only `model_group` entries carry. `models` is `null` instead of a list. The single limiter shown is `enqueued_batch_requests`, here set to 500000, rather than a per-minute request or token limit. Treat 500000 as a sample figure in your fixture.